A travel-booking agent pulls its tools from a partner's MCP server through the MCP connector, and the partner adds tools without warning. The developer wants to discover upgrade failures in staging, not from customers.

Claude Fable 5.2 rejects a request with a 400 error when it fails the prefix check, meaning thinking blocks were sent back after `system`, `tools` or earlier messages changed. To find those edits before switching production traffic, run Anthropic's test for prefix check failures against the model in use now, Claude Fable 5.1 or Claude Opus 5.5.

This agent needs a second run. Because it uses the MCP connector without pinning the server's tool list, the test should also target `claude-fable-5-2`. An MCP tool list that changes between requests counts as an edit for Claude Fable 5.2 thinking blocks, but not for Claude Fable 5.1 or Claude Opus 5.5 blocks, so the older models wouldn't reveal it.